On by default, `deletion_protection` makes Anthropic's Terraform provider (beta) fail any attempt to destroy or replace the protected resource. The failure continues until protection has been turned off in an apply of its own, so the work is a sequence: apply once to disable protection, then run the destroy or the replacing change. Get the user's agreement before disabling it. Coverage is incomplete, because some resource types have no `deletion_protection` at all, so check a type's Terraform Registry page before relying on it.